A contractor is adapting a staff training app for a transport department that uses Zoom's government version. He prefers to set the destination in the initialization code, where reviewers will see it.

The framework-integrations guide in the Zoom plugin for Claude (anthropics/knowledge-work-plugins) lists this as its second option for using the Zoom Video SDK with Zoom For Government (ZFG): a custom web endpoint. In `client.init`, the second argument is the library address on source.zoomgov.com instead of `'Global'`, and the options object sets `webEndpoint` to `'www.zoomgov.com'`.

```javascript
client.init('en-US', 'https://source.zoomgov.com/videosdk/1.11.0/lib', {
  webEndpoint: 'www.zoomgov.com',
});
```

The first option is installing the package version `1.11.0-zfg`. The guide also says that ZFG requires a separate SDK key from marketplace.zoomgov.com.